To provision the agent and environment of the assistant-ui × Claude Managed Agents quickstart, a one-time step that writes into `claude-lock.json`, you need ant 2.0 or later and a way to authenticate. Running `ant auth login` works, and so does exporting `ANTHROPIC_API_KEY`. A key that sits only in `.env` is not picked up, since the command does not read that file. Claude has no terminal in which to answer the prompt, so the quickstart's CLAUDE.md adds the `--yes` flag, which gives this command:

```
ant apply --yes agents environments
```